`/build-zoom-team-chat-app`, `/build-zoom-phone-integration`, `/build-zoom-contact-center-app` and `/build-zoom-virtual-agent` are product-specific build workflows in the Zoom plugin for Claude. `/build-zoom-team-chat-app` builds Team Chat user or chatbot integrations. `/build-zoom-phone-integration` builds Zoom Phone integrations around Smart Embed, APIs and events. `/build-zoom-contact-center-app` builds Contact Center app, web or native integrations, and `/build-zoom-virtual-agent` builds Virtual Agent web or mobile wrapper integrations.